The head of tooling at a fintech startup had two wishes for Claude Code: approve a small number of MCP servers, and separately ban one troublesome server that people kept installing. He wondered whether he had to choose between approving and banning.

One policy can hold both an allowlist and a denylist:

```json
{
  "allowedMcpServers": [
    { "serverUrl": "https://mcp.sentry.dev/*" },
    { "serverCommand": ["python", "/usr/local/bin/approved-server.py"] }
  ],
  "deniedMcpServers": [
    { "serverName": "dangerous-server" },
    { "serverUrl": "https://*.untrusted.example.com/*" }
  ]
}
```

Under the allowlist, remote servers must match the URL pattern and local stdio servers must match the command exactly. The denylist is checked first. With this configuration in managed settings, a server named `dangerous-server` is blocked on its name alone, and servers at `https` subdomains of `untrusted.example.com` are blocked by URL. A denied server stays blocked even if it also matches the allowlist.